Two questions decide whether a Claude API workload can start at low effort (the parameter for how much the model thinks and verifies) and escalate only when needed. Can something, such as a test suite, reliably identify the failures? If the checker accepts wrong output, that output slips through. Can failed tasks afford to finish later? Anything that misses on the first try waits through two runs. A trustworthy failure signal and extra latency on failures are the conditions attached to re-running failures at higher effort.